**Q: I'm curious how Magnific's own engineers explain the move to Claude. What did they say it changed?**

Francisco Castro, VP of Engineering at the AI creative platform Magnific, framed it as a change in what the product is. "The latest shift is from tools to agents," he said. "That needs a strong reasoning and tool-use model at the centre, and that's where Claude came in." Enterprise customers set brand constraints for every asset, and earlier orchestrators, the models directing Magnific's tools, slipped on those constraints. According to Castro, "newer Claude models changed that with reliable tool use over long sessions and much stronger instruction following." Anthropic's case study lists Claude Opus 5.5 and Sonnet 5.5 as the models powering Magnific's agent.